Model-named techniques in Anthropic's prompting best practices are the exception to the guide's general scope. When a technique names a particular Claude model, treat it as measured on that model, and test it against your own evaluations before you apply it to another model. Every technique that names no model applies to current Claude models, a group that includes Claude 4.6 and later models and Claude Haiku 4.5.